**I disabled web search, so my agent is off the web now, right?** It's a Claude Managed Agents agent in C# that only refactors code, and I added one entry to the toolset.

One entry covers only one of the two web tools. The agent toolset has both web fetch and web search, and each gets its own config object. Since a refactoring job has no need for the web, put both in the toolset's `Configs` list with `Enabled = false`:

```csharp
var toolset = new BetaManagedAgentsAgentToolset20260401Params
{
    Configs =
    [
        new BetaManagedAgentsWebFetchToolConfigParams { Enabled = false },
        new BetaManagedAgentsWebSearchToolConfigParams { Enabled = false },
    ],
};
```

Pass it to the beta method `client.Beta.Agents.Create` as `Tools = [toolset]`. Turn these tools on only for agents whose work requires the web.